**System requirements for the Claude desktop app? Older laptop, university account.**

Claude for Desktop is available to Claude for Education users on macOS and Windows. A Mac needs macOS 11 (Big Sur) or higher, and a Windows PC needs Windows 10 or higher. To install it, visit the Claude downloads page and follow the installation instructions. Afterward, open it from the Applications folder on a Mac or from the Start menu on Windows. If your laptop runs an older operating system than these, you can still reach Claude by signing in at claude.ai in a web browser with your university email.